**What stops a push from a cloud session**

A branch protection rule won't stop a Claude Code cloud session's push when the connected GitHub access is allowed to bypass it. In Anthropic-hosted environments, GitHub evaluates the repository's rulesets and branch protection rules against that access to determine which branches may be updated. Attempts to delete a branch, or to push a tag or any other non-branch, fail for a different reason: the component that refuses them is the GitHub proxy, through which the session's GitHub traffic passes.